Yesterday morning Dmitri, a mobile developer, verified his phone and steered his desktop coding session without trouble. This afternoon the same phone asks him to verify again, and his second browser is asked separately.

His organization has Trusted Devices on, a setting that is off by default and available on Pro, Max, Ultra, Team, and Enterprise plans. Interacting with a Claude Code Remote Control session then requires two things together. The first is an enrolled device: each browser, phone, or desktop app enrolls its own credential, so his phone's enrollment doesn't cover the browser. The second is a recent sign-in, no more than 18 hours old, unless claude.ai accepts a device-bound sign-in, where a browser such as Chrome ties the sign-in to a key stored on the computer.

On the phone, he confirms presence with biometrics or signs in again.